**Request body for `POST /v1/organizations/plugins/{plugin_id}`**

`served_version_id` is both required and the sole field that this Claude Enterprise Plugins API endpoint can update. A valid body looks exactly like this:

```json
{"served_version_id": "pluginver_..."}
```

Five mistakes produce a `400`: leaving the field out, sending `null`, including any additional field, giving a value that lacks the `pluginver_` prefix, and giving the word `latest`. A correctly prefixed ID that does not belong to this plugin's versions produces a `404` instead. Valid IDs come from `GET /v1/organizations/plugins/{plugin_id}/versions`.